Code that reads the ID of a just-deleted Managed Agents session on Amazon Bedrock should take it from `session_id`. The response of the Claude API's beta Delete Session (Amazon Bedrock) endpoint can show the identifier in a second field too:

```json
{
  "id": "sesn_011CZkZAtmR3yMPDzynEDxu7",
  "session_id": "sesn_011CZkZAtmR3yMPDzynEDxu7",
  "type": "session_deleted"
}
```

That other field, `id` on `BetaManagedAgentsDeletedSession`, carries a deprecation notice that points to `session_id`.